A follow-up question can reach Claude without the system prompt or earlier history being uploaded again, provided the opening Python call created a message thread (Claude API, beta). The follow-up holds only the new message, keeps the same model, cache setting and beta list, and includes `max_tokens`. It must not include `system` or `tools`. What links the calls is `previous_message_id`, set to `first.id`.

```python
client = anthropic.Anthropic()
shared = dict(
    model="claude-opus-5-6",
    max_tokens=1024,
    cache_control={"type": "ephemeral"},
    betas=["message-threads-2026-08-12"],
)

first = client.beta.messages.create(
    **shared,
    system="You are a chemistry tutor.",
    messages=[{"role": "user", "content": "Explain molarity."}],
    thread={"type": "create"},
)
second = client.beta.messages.create(
    **shared,
    messages=[{"role": "user", "content": "Give me a practice problem."}],
    thread={"type": "continue", "previous_message_id": first.id},
)
```